`user` and `managed` are the only two organization roles that the Admin API can assign in a Claude Enterprise organization. The restriction covers both places where a role is set: creating an invite and updating a member's role. The three administrative roles, `owner`, `membership_admin` and `primary_owner`, are assigned in claude.ai organization settings. Members who hold one of them can be neither modified nor removed through the API.